**Spare memory first, then one setting**

One gibibyte of memory to spare on the host is the first thing to verify before enabling the Files API (preview) on a Docker Compose stack of self-hosted Claude Managed Agents. Next, the server is told to store files in the `files` volume, which is destroyed with all of its contents if anyone runs `docker compose down -v`. The setting that does this is added to `compose.config.yaml`:

```yaml
files: {store: {backend: directory, directory: {path: /srv/files}}}
```